**I copied the regional host pattern and wrote `eu-aiplatform.googleapis.com` for EU-wide routing of Claude on Google Cloud. Did I get that right?**

No, multi-region endpoints on Claude Models on Google Cloud (Google managed) have their own host format. The region value `"eu"` goes with `aiplatform.eu.rep.googleapis.com`, and `"us"` goes with `aiplatform.us.rep.googleapis.com`. The `{region}-aiplatform.googleapis.com` pattern belongs to regional endpoints, which name one region such as `"europe-west1"`.

A multi-region endpoint sends requests to any region in the European Union (`"eu"`) or in the United States (`"us"`). It fits when data residency has to hold within that broad geography and you want higher availability than a single region gives. Budget for it: on Claude 4.5 and later models, it costs 10 percent more than the global endpoint.